**Q: My understanding is that the canva-creator skill has Claude sort out all the photos and field values before generating anything, instead of kicking off designs as soon as the content calendar exists. Is that correct?**

Yes. To keep Canva autofill from rendering empty placeholders, the canva-creator skill in Anthropic's small-business plugin prescribes this order:

1. Build the calendar.
2. Inventory every autofill field, slot by slot.
3. Upload any missing product images.
4. Confirm all field values with the owner.
5. Generate the designs in parallel, with every field pre-populated.

The pattern it rules out is firing all the `POST /autofills` calls straight after the calendar is built. In the skill's example of that mistake, half the designs come back with empty image placeholders because the product photos weren't uploaded first.